Observation calls in the browser use tool (`browser_toolset_20260801`) are `screenshot`, `read_page` and `get_page_text`. On supported models such as `claude-opus-5-5`, Claude typically closes a batch (a turn with several browser calls) with one of them, so your application need not return a screenshot after each call. It may also volunteer an observation, such as a fresh screenshot or accessibility tree, as an extra content block on the batch's last result, which saves a round trip. A tab-management result must be exactly one `browser_state` block, so the extra block belongs on the last result that isn't a tab-management call.